# Design note: timing controls in Claude Code's screen reader mode

Claude Code's opt-in screen reader mode drops boxes, progress animations, and in-place redraws in favor of labeled lines that VoiceOver, NVDA, or a similar tool reads in sequence. It supports whole conversations, including approving tool permissions and reviewing output. Three environment variables control timing within the mode. Each acts at a different moment, and each has its own minimum version.

**At startup.** Claude Code first prints a confirmation line, such as `[Screen Reader Mode: on via flag]`, and then pauses before drawing the first prompt so that the screen reader can finish the line. The pause lasts 3 seconds unless you change it, and pressing any key ends it. `CLAUDE_AX_STARTUP_QUIET_MS` sets its length, on Claude Code v2.1.217 or later.

**Before a line is written.** When `CLAUDE_AX_PREPARK_MS` is set, Claude Code holds the terminal cursor at the start of the current line for that many milliseconds before it writes a new or changed line. This variable needs v2.1.233 or later.

**After a plan is approved.** `CLAUDE_AX_ANNOUNCEMENT_HOLD_MS` gives the number of milliseconds during which the screen stops updating once you approve a plan. The pause lets your screen reader announce the new permission mode. It needs v2.1.288 or later.

| Variable | Moment it affects | Minimum version |
| :- | :- | :- |
| `CLAUDE_AX_STARTUP_QUIET_MS` | Between confirmation line and first prompt | v2.1.217 |
| `CLAUDE_AX_PREPARK_MS` | Before a new or changed line | v2.1.233 |
| `CLAUDE_AX_ANNOUNCEMENT_HOLD_MS` | After plan approval | v2.1.288 |